The agent ID is how Claude Tag transcripts name a Slack channel. It matters when removing a channel with Anthropic's Terraform provider: export any transcripts that you must keep before destroying the `anthropic_beta_claude_tag_slack_channel` resource. The export comes after checking the channel in claude.ai and before deleting the resource block and running the second `terraform apply`. Removal can't be undone. The provider calls the Claude Tag API, a beta that only Claude Enterprise organizations can use.